Sending the same removal twice does not succeed twice. After the first request deletes a target's installation setting on an organization-owned plugin, that target holds no setting of its own, and the Claude Enterprise Plugins API rejects removal from such a target. The same applies to `organization` when `organization_installation_preference_inherited` is already `true`, meaning the plugin follows its marketplace's default. In both situations `DELETE /v1/organizations/plugins/{plugin_id}/installation_settings/{target}` responds with `404`.